Dana leads a data engineering team that is about to publish an internal Claude Code plugin. Three engineers each named their slash commands in a different style, and she needs a short set of rules to settle on before review.

The command-development reference in the plugin-dev plugin (anthropics/claude-plugins-official) offers four guidelines for plugin command names. A name should be descriptive and action-oriented. It should avoid conflicts with common command names. When it has several words, hyphens should join them. Finally, authors should consider prefixing the plugin's name, which helps keep the command unique; this last point is a suggestion to weigh.

Because a plugin command takes its name from its Markdown file in `commands/`, Dana applies the rules by renaming files. A file named `analyze-performance.md` gives `/analyze-performance`, a hyphenated name that describes an action.